**Sourcegraph plugin in Claude Code: what do I configure first?**

Two environment variables have to be set before you start using the plugin's commands and prompts:

```
SOURCEGRAPH_ENDPOINT
SOURCEGRAPH_ACCESS_TOKEN
```

The Sourcegraph plugin works by connecting Claude Code to your Sourcegraph instance via MCP, and its usage instructions put setting these variables as the first step. Once both `SOURCEGRAPH_ENDPOINT` and `SOURCEGRAPH_ACCESS_TOKEN` are in place, you can try a slash command such as `/sourcegraph:sg-search` or `/sourcegraph:sg-file`, or write a request in plain language.